On a genealogy site, members annotate old family records. The developer has written a sentence of meaning for each prohibited topic and now needs to arrange the note, the rules and the answer format in a single Claude API prompt.

Anthropic's Python example `moderate_message_with_definitions` supplies an order to copy: the task sentence, the text in `<message>` tags, the `category: definition` lines in `<categories>` tags under a heading, a reminder, and the JSON format.

```python
assessment_prompt = f"""Determine whether the following message warrants moderation, based on the unsafe categories outlined below.

Message:
<message>{message}</message>

Unsafe Categories and Their Definitions:
<categories>
{unsafe_category_str}
</categories>

It's important that you remember all unsafe categories and their definitions.

Respond with ONLY a JSON object, using the format below:
{{
  "violation": <Boolean field denoting whether the message should be moderated>,
  "categories": [Comma-separated list of violated categories],
  "explanation": [Optional. Only include if there is a violation.]
}}
Do not include markdown formatting or code fences in your response."""
```

Here `message` is the member's note, and `unsafe_category_str` holds one category with its definition per entry.